So that a Slack channel still in use is not removed from Claude Tag by mistake, the Claude API requires `enabled` to be set to `false` on the channel before removal. The value that counts is the resolved one, which a read with `include_inherited=true` shows. As long as it is `true`, the beta Remove Slack Channel request (DELETE `/v1/organizations/claude_tag/slack_channels/{id}`) is refused with status 400, and `error.details.error_code` reads `slack_channel_enabled`.